**Q: Once an agent's baseline is set, it should stay frozen so any change stands out, right?**

Not at the top tier of Anthropic's Zero Trust for AI agents guide. A baseline is the record of how an agent normally behaves, and the Advanced tier calls for updating it as the agent's behavior legitimately evolves. That tier adds drift detection alongside the updates: monitoring looks for gradual drift that might indicate a slow poisoning attack. Alerts should fire on two kinds of change, sudden anomalies and gradual divergence. Even the manual Foundation tier expects definitions to be reviewed and updated as agent functions evolve.